Zoom WebSockets are best for real-time dashboards and high-frequency events, according to the Zoom plugin's guide "Retrieve Meeting Details and Subscribe to Events". Webhooks, the HTTP-based alternative for receiving Zoom events on a server, get a different recommendation in the same comparison. The guide says they are best for standard backend processing.